**Decision guide: pause, archive, or delete a Claude project**

Projects, in public beta on Pro, Max, Ultra, Team, and Enterprise plans, let Claude run your tasks as parallel threads. Three controls stop a project, and they differ in what survives.

**Choose Pause for a temporary halt.** The **Pause** button is in **Project settings > Advanced**. It interrupts the project conversation and all running cloud threads, and it blocks new threads, scheduled task runs, and messages. To lift it, click **Resume** in the same place or on the banner shown where the project's message box normally is. A paused thread continues once you message it after resuming.

**Choose Archive when you want the project out of sight but may return to it.** **Archive**, in the project's sidebar menu, hides the project from the sidebar and archives its cloud threads. Any that were running or watching a pull request stop, and scheduled tasks don't run while the project stays archived. To restore it, open it from the Projects page, click **Unarchive**, and tell Claude in the project conversation which work to pick up.

**Choose Delete only when you need nothing from the project again.** **Delete**, also in the sidebar menu, removes the project with its threads, memory, and files, and turns off its scheduled tasks. There is no undo. Branches and pull requests that threads pushed to GitHub remain as they were.

**One exception covers both Pause and Archive.** A thread running on your own computer carries on after either action. Stop it by clicking the laptop icon in the thread's header and selecting **Disconnect**.